**Replacing a pasted API key in an EKS pod**

A recipe-planning app runs its backend in Amazon EKS pods, and the developer has been copying an API key into each deployment by hand. She wants the pods to prove who they are instead.

Workload Identity Federation on Claude Platform fits this goal: an AWS workload authenticates to the Claude API by exchanging a signed OIDC identity token. For the Anthropic side of the setup, she opens the Workload identity page of the Claude Console at `platform.claude.com/keys/workload-identity`, clicks **Connect workload**, and chooses the **AWS** tile.

The wizard then guides her through three resources. It registers the federation issuer (her cluster's OIDC issuer URL), creates a service account, and creates the federation rule that matches the pod's token to that service account. If she prefers a script to a form, she can send the same values to the Admin API.